**Worked example: passing the On-Call Kit's Validate gate**

Setup of Anthropic's On-Call Kit (anthropics/oncall-kit, an unmaintained reference implementation) runs through Discover, Mine, Interview, Validate and Install, numbered 0 to 4 and followed by shadow mode, in which diagnoses go to a review channel until they prove reliable. Gates are hard stops for human sign-off. Nothing activates before Phase 4, and nothing pages anyone until after shadow mode.

Suppose that a team has finished Mine. Claude read the last 30–90 days of resolved incidents from pager history, alert-channel threads and postmortems. It clustered them into failure classes, drafted one file per class in `skills/triage/references/*.md`, seeded `lessons.md`, and proposed a routing tree in `ONCALL.md` from CODEOWNERS plus who actually responded. A human reviewed every draft, with low-confidence entries still marked.

Validate replays 5–10 holdouts, which are past incidents reserved during Mine and never used for drafting, so the test is blind. Each is graded ✅, ⚠️, ❌ or 🚫 in a fresh context. Passing takes at least 70% ✅+⚠️ and zero 🚫, the harmful grade. Three hypothetical results for ten holdouts show the arithmetic:

| ✅ | ⚠️ | ❌ | 🚫 | ✅+⚠️ | Outcome |
|---|---|---|---|---|---|
| 6 | 1 | 3 | 0 | 70% | Pass, go to Install |
| 5 | 1 | 4 | 0 | 60% | Fail, return to Mine |
| 8 | 1 | 0 | 1 | 90% | Fail, return to Mine |

The third run fails on its single 🚫 despite the highest score.

Returning to the drafting phase fits the rule that runs through the kit, taken from anthropics/code-migration-kit-with-claude-code: a wrong diagnosis calls for fixing the playbook behind it, not just the answer. One-off misses are corrected in the thread, and a repeated miss means amending a playbook file.